**Finding out which event a Claude API webhook reports**

A handler that needs to tell an `agent.updated` event from a `session.created` event cannot use the outermost `type` of the payload, because in the Claude API beta webhooks that field holds the constant `"event"` for every payload. The name to branch on is `data.type`. The nested `data` value is a `BetaWebhookEventData` object, and it is wrapped, together with `type`, `id` and `created_at`, in the four-field envelope called `BetaWebhookEvent`.